**Reading a preserved-thinking diagnosis on the Claude API**

A `thinking` block that Claude returns carries a `signature` that ties it to the conversation that came before it. On models that run the *prefix check*, such as Claude Fable 5.1, a replayed block verifies only if that earlier conversation is unchanged. An edit that fails the check is a *prefix break*.

Each type of break has a `pattern` word and a `kind`. The API's diagnosis header and the `prefix_diff.py` script, which compares requests, use the same pattern words. The script adds attribution lines that locate the edit, and its `--scan` option reports heuristic leads in the application's code.

Four patterns concern the parts of a request outside `messages`:

| Pattern | Kind | Attribution line |
|---|---|---|
| `system_rerendered` | `system_changed` | `system[i] changed at char N` |
| `tool_set_changed` | `tools_changed` | `tools: X added` / `removed` |
| `tool_schema_changed` | `tools_changed` | `tools: X description changed at char N` |
| `system_and_tools_changed` | `multiple` | lines for both `system` and `tools` |

`system_rerendered` points to a prompt rebuilt with per-request values: the time, the cwd, an account line, memory or instruction files, flags, or version strings. The remedy is to render once, store the bytes, and replay them.

The two tool patterns share a kind but differ in cause. In `tool_set_changed` the membership of `tools` changed after the first request, because a plugin or MCP server connected late, a provider disconnected, or a permission changed; declaring everything at the start prevents it. In `tool_schema_changed` the names match, but a date, refreshed token, live listing or version altered a description or schema, so each definition should be frozen as sent.

`system_and_tools_changed` means that both were rebuilt while the messages stayed untouched. A connector landing on request 2 causes it, and so does a restart or resume. Replaying the stored text fixes it, across model switches too.